An admin who wants an effort-level cap in Claude Code chosen model by model writes it under `modelSettings`. The alternative is to place the cap at the top level of the settings. In both locations the setting has the same name, `maxEffortLevel`, which Anthropic added so that admins can keep spend predictable.